With just one kiln temperature to report back to a pottery studio's firing agent, a developer reaches for the simplest call he can imagine: pass the reply object on its own.

The Claude Managed Agents TypeScript SDK shapes the call differently. `client.beta.sessions.events.send` takes the session ID as its first argument and an object of the form `{ events: [...] }` as its second. A lone event still sits inside that array. The kiln reader is a custom tool, a function the client runs, so its output goes out like this, where `event` is the `agent.custom_tool_use` event being answered:

```typescript
await client.beta.sessions.events.send(session.id, {
  events: [
    {
      type: "user.custom_tool_result",
      custom_tool_use_id: event.id,
      content: [{ type: "text", text: "Kiln A is at target temperature." }],
    },
  ],
});
```

A single `user.tool_confirmation`, which approves or denies a call, is wrapped in an `events` array too.